**I sent `user.interrupt` to my Claude Managed Agents session. That kills the background workflow too, right?**

No. In Claude Managed Agents (beta), a workflow run is the background execution of a program that the agent wrote to coordinate many other agents. Sending `user.interrupt` without a `session_thread_id`, or with the primary thread's ID, stops the agent's current turn and leaves every run open.

What happens to those runs next isn't fixed: they might pause, or they might carry on working. The run events might not reveal which of the two happened, so your client shouldn't assume either. If you want the runs to end, send a `user.message` that asks the agent to stop them.